**Lab notes: a first preserved-thinking measurement on Claude Fable 5.2**

*Goal.* Record how often our harness invalidates replayed `thinking` blocks by changing earlier content, using requests captured on an older model and the drop-block probe, which replays them on the Claude API.

*Setup.* The self-test came first, to prove that the check fires. We used a test key, since it must never run against production traffic.

```text
python3 shared/preserved-thinking-migration/drop_block_probe.py --self-test --model <the target model id> --yes
```

*Sorting the captures.* Claude Fable 5.2 turns some requests away before the check starts, so these were listed for conversion ahead of measuring:

- `thinking.type` set to `enabled` or `disabled`
- `tool_choice` forced with `any` or `tool`
- `temperature`, `top_p` or `top_k` away from their defaults
- a final assistant message used as a prefill, which the probe leaves untouched and whose 400 lands in the "not evaluated" line

*Excluded from this run.* Captures with a `computer_20251124` tool get a 400 on Claude Fable 5.2 off Amazon Bedrock. So do captures naming an advisor other than `claude-fable-5-2` or `claude-mythos-5-2`. Conversion can't rescue either group, and they will be measured on their current model if it runs the check.

*Baseline, taken before any fix.* On a slice of 40 conversations, 10 had at least one prefix break, a share of 25%. We logged the first breaking turn of each of the 10 from the same slice.

*Eval score.* Last month's score for the current harness is on file, but some of those runs received 400s from the check. It is marked as not a clean baseline.